**Reading an agent's definition from a shell**

With an agent's ID in `$AGENT_ID` and an API key in `$ANTHROPIC_API_KEY`, a single curl command fetches a Managed Agents agent from `api.anthropic.com`. The key is passed in the `Authorization` header after the word `Bearer`.

```bash
curl https://api.anthropic.com/v1/agents/$AGENT_ID \
    -H 'anthropic-version: 2026-10-21' \
    -H 'anthropic-beta: managed-agents-2026-04-01' \
    -H "Authorization: Bearer $ANTHROPIC_API_KEY"
```

This command calls the Claude API's beta Get Agent endpoint, `GET /v1/agents/{agent_id}`.